**Worked example: testing the browser driver without a model**

A developer has cloned anthropics/claude-quickstarts and wants to see the Browser Toolset Quickstart work before using an API key. The project has three file pairs: `run.py` / `run.ts` builds the example driver, hands it to the tool runner and prints the model's messages; `cdp_browser.py` / `cdp-browser.ts` is that driver, a subclass of the SDK's abstract browser toolset; and `exercise.py` / `exercise.ts` drives the toolset with no model. The third pair fits, and it needs no key.

```bash
python exercise.py        # Python
npm run exercise          # TypeScript
```

The script serves a small page on localhost and starts the driver under a policy that admits only that page. It sends the calls a model would send, through the entry point the tool runner uses, and prints every `tool_result` as the model would see it.

Four calls are answered:

- `navigate`, which in this driver returns once the document is parsed.
- `read_page`, which reports headings, links, buttons and form controls, each tagged with a `ref_N`.
- `left_click` on a `ref_N` from that read. The tool also accepts a coordinate.
- `get_page_text`, which shows what the click did.

Two calls come back refused with `is_error`: a `navigate` to the same page by `127.0.0.1`, and a `wait` longer than 30 seconds. Any call that returns differently makes the script exit non-zero.

The run touches all five tools the driver implements; the driver additionally gives the `browser_state` report of its one tab. The Anthropic SDK contributes the tool schemas, the URL checks around the developer's policy, the refusal of unimplemented tools and the tool runner.